**Benchmarks aside, did day-to-day coding feel different for the Cursor engineer who tested Claude Fable 5?**

By his account, yes. Nate Schmidt, who works on evals at Cursor, used Claude Fable 5 on his own engineering workflows and personal tests and found he had stopped repeating his goals. Reminding the model of context, spelling out the solution and auditing the results were no longer necessary. In Anthropic's July 2026 customer story he said, "I don't feel like I have to bootstrap Claude Fable 5 to understand the world I exist in and the problem I'm trying to solve. The model just has a sense of it out-of-the-box."